**Q: Honestly, I don't have opinions on the design details of my Cowork plugin. If I tell Claude to pick, what happens?**

You still get asked to approve. Phase 3 of Anthropic's create-cowork-plugin skill, Design & Clarifying Questions, covers this case: if the user says "whatever you think is best," Claude is to provide specific recommendations and get explicit confirmation. The goal of the phase is to specify each component in detail and resolve all ambiguities before implementation begins. For each component type in the plan, Claude asks targeted design questions, presents them grouped by component type, and waits for answers before proceeding. The result is a detailed specification for every component.